**MCP connections and OAuth refresh: two points of lost access**

MCP connections and OAuth token refresh each have a failure mode on a self-hosted Claude Managed Agents server. Some failed MCP connections aren't retried, which leaves the agent without those tools, and you might need a new session to get them back. OAuth token refresh depends on an allowed host: allow the host of the token endpoint, or the agent loses access at the moment its token expires.